**Briefing: the Utility Agents and the case for opus**

*Subject.* The claude-automation-recommender skill in the claude-code-setup plugin for Claude Code lists eight subagent templates, a subagent being a specialized Claude instance that runs in parallel. Three are Code Review Agents (code-reviewer, security-reviewer, test-writer), three are Specialized Agents (api-documenter, performance-analyzer, ui-reviewer), and two are Utility Agents, covered here. The skill describes all of them as common patterns and advises designing custom subagents for a codebase's specific review and analysis needs.

*dependency-updater.* Its purpose is safe dependency updates. The skill recommends it when `npm outdated` has results, when `npm audit` shows warnings about security advisories, or when packages are a major version behind. Updates are made incrementally with testing. The template uses sonnet and the tools Read, Write, Bash and Grep.

*migration-helper.* This one handles framework and version migrations. A very old framework version, deprecation warnings that signal coming breaking changes, or planned refactoring with architectural changes are its triggers. It plans and executes migrations incrementally with Read, Write, Grep, Glob and Bash.

*Model choice.* Of the eight templates, migration-helper alone is assigned opus, with the stated reason "complex reasoning needed"; the other seven use sonnet. That split follows the skill's model selection guide:

| Model | Best for | Trade-off |
|---|---|---|
| haiku | Simple, repetitive checks | Fast, cheap, less thorough |
| sonnet | Most review/analysis tasks | Balanced (recommended default) |
| opus | Complex migrations, architecture | Thorough, slower, more expensive |